**`--cascade=orphan` through `get pods`: the Helm stop order**

`kubectl delete deployment,replicaset` with `--cascade=orphan` opens the sequence that stops a compromised Claude Enterprise MCP tunnel stack on Helm. Run it only after the Owner has archived the tunnel. Argo CD installs turn off automated sync first, and both Argo CD and `kubectl apply` installs omit the `helm uninstall` line.

```bash
kubectl delete deployment,replicaset -n mcp-tunnel -l app.kubernetes.io/instance=mcp-tunnel --cascade=orphan
kubectl delete pod -n mcp-tunnel --grace-period=1 \
  -l app.kubernetes.io/instance=mcp-tunnel,app.kubernetes.io/component=gateway
helm uninstall mcp-tunnel -n mcp-tunnel
kubectl -n mcp-tunnel get pods
```